The tres-asset-balance-validation skill in the TRES Finance plugin for Claude Code reads DeBank's DeFi positions from the `all_complex_protocol_list` endpoint. For each protocol it goes through `portfolio_item_list`, extracting `asset_token_list` for supply tokens and `reward_token_list` for rewards. The position label combines the protocol's `name` with the item's `name`, such as "Lending" or "Liquidity Pool".